Project instructions carried over from a computer's earlier third-party sessions began applying immediately, with no review step for the user, in Claude Desktop v20.12914.0 (2026-12-31). This holds only when automatic import is turned on. An administrator controls it through `automatic3pImport`, which is part of the `claudeAiImport` setting in Claude Desktop managed configuration.